**Throttled on launch day with rate-limit headroom left**

A product goes live, and its calls to the Claude API rise steeply from a quiet baseline. The team compares its usage with the organization's rate limits and finds that it hasn't reached them, yet responses come back as 429 with type `rate_limit_error`. The steepness of the increase can itself trigger that status. The limits responsible for this behavior are called ramp limits.